**Is `user_ids[]` plus `updated_at.gte` still the way to track specific users?**

*Our Claude Enterprise job has long called the Compliance API chat list with a few `user_ids[]` and an `updated_at.gte` bound to catch changes for our custodians. Fine to keep?*

Plan to replace it. On List chats, combining `user_ids[]` with any `updated_at.*` bound is deprecated, and after September 22, 2026 such requests will be rejected with a 400 error.

To follow a set of custodians by update time, drop `user_ids[]`, run the organization-wide walk with `order_by=updated_at`, and pick out the custodians' chats from the results. Each listed chat includes a `user` object with `id` and `email_address`. The user-filtered listing remains the right tool for exports ordered by `created_at`.